**The `mods active` line and `not loaded:`**

In Claude Code, `/plugin` shows a `mods active` line. When nothing a mod adds appears and this line doesn't name the mod, the mod's hooks module didn't load. If the cause was a refusal by Claude Code, the debug log contains a line beginning with `hooks module`, then the mod's name, then `not loaded:` and the reason. For a mod loaded with `--plugin-dir`, an example is:

```text
hooks module first-mod@inline not loaded: disableAllHooks in managed settings
```